Olu wants developers to sign in to Claude Code through a company-internal name. He plans a load balancer in front of Cloud Run and assumes he must loosen the ingress setting to let it through.

For Claude apps gateway he can leave `--ingress=internal` alone, because that setting already admits traffic from internal Application Load Balancers. The wider `internal-and-cloud-load-balancing` only adds external Application Load Balancers, and the `/login` private-network check rejects their public addresses.

He provisions an internal Application Load Balancer himself, since Cloud Run doesn't create one, gives it an internal DNS name and certificate, and sets `listen.public_url` in `gateway.yaml` to that hostname:

```yaml
listen:
  public_url: https://claude-gateway.internal.example.com
```

The Google Cloud worked example assumes this topology; it is meant for adaptation rather than as a supported production deployment.